"Reference deployment" is the status of what you get by following the steps that deploy the Helm chart for an MCP tunnel in Claude Enterprise. Those steps include rendering the chart to `rendered.yaml` for review and installing it on Kubernetes, for example with Helm or Argo CD. The outcome is a starting point. Adapting it to your organization's security requirements is your responsibility as the engineer who deploys the tunnel stack.